The trust boundary of a Claude Managed Agents (beta) session extends to the `.claude/skills/` folder of every GitHub repository it mounts. Skills stored there are instructions to the agent, and the platform loads them at session start with no review step. Anyone able to commit can add a skill or edit an existing one, whether the change comes from a contributor, a merged external PR or a compromised dependency. Mount only repositories you trust.